**Q: My assumption has always been that a Claude API agent either follows its scaffold prompt or tunes the whole thing out. Can I just spot-check one instruction and generalize?**

No, expect a mixed picture within one prompt. The check to run is an engagement census, which counts in existing transcripts the artifacts each instruction demands, after subtracting the prompt's own mentions. In one measured case, a forced-reasoning ritual (an instruction demanding a reasoning block) counted zero everywhere. A plan-file instruction in that same case was engaged in 17 of 20 runs.

Spot-checking either one alone would have given the wrong conclusion about the other. Those counts belong to that case and are not a rule for any given Claude model, so count each instruction separately on your own transcripts.